Before scheduling a sprint, an engineering manager at a fitness startup needs a checklist of what must already exist so her two developers can start on a Mac app for live workout classes. The video will run on the Zoom Video SDK.

The macOS Video SDK skill, part of the partner-built Zoom plugin for Claude, lists three prerequisites:

- The team needs an Xcode macOS app set up with the SDK frameworks.
- It needs a token backend service. In the skill's implementation path, this backend issues the short-lived Video SDK token in the first step, before the app initializes the SDK and joins a session.
- It needs audio/video/screen permissions and entitlement checks.

Her checklist therefore covers more than the desktop code. One item lives in the Xcode project, another is server work, and the third concerns the permissions and entitlements for audio, video and the screen.